**inventory-planner: zero-velocity items and the seasonal exception**

The inventory-planner skill in Anthropic's Small Business plugin tells Claude never to compute days of cover (how long stock will last) for a zero-velocity item, meaning one with no units sold in 28 days. Nothing is selling, so nothing is running out, and the resulting number is either an error or nonsense. There is one exception to treating such an item as a slow mover. If it falls inside a season the owner has named, it goes on a dated watch list instead of the clear-out list.